# Dynamic workflows in Claude Managed Agents

Some jobs break into many pieces: several hundred documents to review, or a large set of sources to check against each other. Claude Managed Agents, which is in beta under the `managed-agents-2026-04-01` header, handles such jobs with dynamic workflows. They belong to the `multiagent_20261001` type of an agent's `multiagent` block, a type that Amazon Bedrock does not offer.

## Workflow and workflow run

A *workflow* is a program that the agent writes. It runs many agents in phases and merges what they return. One execution of that program is a *workflow run*, and the server carries it out in the background. Meanwhile the agent that wrote the program can continue with other work or end its turn. The agents inside a run are able to work simultaneously, so a long task can finish earlier than it would if a single agent took the pieces one after another.

## Who starts a run

The agent does. A developer sends a `user.message` that describes the work, and the agent determines whether a run is warranted and when to begin it. No additional API call is involved. The developer's influence comes through wording, in that message or in the agent's system prompt, that says when a run is appropriate. Permission policies do not gate the start of a run. They govern the tools that the run's agents call once it is going.

## Watching a run

Events about the run come through the session's event stream. Every agent in the run also works in a session thread, and an application can list those threads, read them, and stream them. For a review of 300 contracts, an application could follow run events on the session stream and read the thread of an individual agent when it needs detail about that agent's work.